`work_id`, `session_id`, `environment_id` and `work_secret` are the four values that Python's `EnvironmentWorker.handle_item()` accepts when it serves an already-claimed work item in a self-hosted Claude Managed Agents environment (beta). TypeScript's `handleItem()` names them `workId`, `sessionId`, `environmentId` and `workSecret`, and Go's `HandleItem()` uses `WorkID`, `SessionID`, `EnvironmentID` and `WorkSecret`. Each is optional: the method reads an omitted one from the matching `ANTHROPIC_*` environment variable. The `ant beta:worker poll` poller does not set `ANTHROPIC_WORK_SECRET`, so you provide that value yourself.